**Chatty question, sorry! I've got my tools wired up for a long-running Claude research agent, but how do I tell it how hard to try and how much room it has?**

Four request-level parameters on the Messages API cover this: thinking, effort, task budget, and compaction. Together they tell Claude how hard to work and how to manage its own context on long agentic tasks. The June 25, 2026 Claude Cookbook agentic search harness, which tests `claude-sonnet-5-5` in Python, sets the first three this way:

```python
THINKING = {"type": "adaptive"}
OUTPUT_CONFIG = {
    "effort": "max",
    "task_budget": {"type": "tokens", "total": 3_000_000},
}
```

That gives adaptive thinking, maximum effort, and a 3,000,000-token total budget. Task budgets need the `task-budgets-2026-03-13` beta, and compaction, configured separately, needs `compact-2026-01-12`.